**Escape in Claude's artifact panel**

Escape moves outward one step at a time in the artifact panel beside a Claude conversation. It first closes an open menu or pop-up, and further presses step out until focus reaches the panel. With focus on the panel itself, one more Escape closes it. The key is the same on Mac and Windows. Legacy artifacts don't have this Escape route out of their content; they are the ones with controls at the top of the panel to view the code, copy the content, or download it.